**I use a screen reader and was hoping to turn on Claude Code's screen reader mode from the project's settings file. Will that work?**

The project file can't do it. `CLAUDE_AX_SCREEN_READER`, the screen reader mode variable, can't be set from the `env` block of project settings (`.claude/settings.json`) or local settings (`.claude/settings.local.json`). The same goes for every other variable starting with `CLAUDE_AX_`, such as `CLAUDE_AX_STARTUP_QUIET_MS`. Use your shell, user settings (`~/.claude/settings.json`), or managed settings.

Three more variables share this limit:

* `CLAUDE_CODE_USER_DIALOG_TIMEOUT_MS`, which sets the timer on an unanswered dialog
* `CLAUDE_CODE_DISABLE_ATTACHMENTS`, which turns off attachment processing
* `CLAUDE_CODE_DISABLE_FILE_MENTIONS`, which stops Claude Code from expanding `@` mentions of files and directories

Claude Code drops any of them found in those files and logs a warning visible with `claude --debug`.